Qonto routed its AI agents' work by complexity, sending each step to the right model on latency, performance and cost. According to Anthropic's case study, the agents' complex missions ran on Claude Opus 4.5 and Sonnet, while simpler steps went to smaller models, including Haiku. Every new model release triggered fresh evals, meaning evaluations, so that each use case stayed on the best model.